**Troubleshooting: prompt caching calls fail after an SDK upgrade**

*Symptom in the Python SDK*

```text
AttributeError: 'Beta' object has no attribute 'prompt_caching'
```

*Symptom in the TypeScript SDK*

```text
TypeError: Cannot read properties of undefined (reading 'messages')
```

*Cause.* Both errors typically show up after you upgrade the Anthropic SDK, or when you copy an outdated code example. The failing code reaches for prompt caching, the feature that reuses already processed prompt prefixes, through a beta prefix. Prompt caching is available on `client.messages`, with no beta prefix.

*Fix in Python.* Replace this call:

```python
client.beta.prompt_caching.messages.create(**params)
```

with this one:

```python
client.messages.create(**params)
```

*Fix in TypeScript.* Replace this call:

```typescript
client.beta.promptCaching.messages.create(/* ... */);
```

with this one:

```typescript
client.messages.create(/* ... */);
```

*Check after the fix.* Changing the method removes the error, but the method name is not what enables caching. The Messages API treats prompt caching as opt-in, so the request must include `cache_control`. You can set it once at the top level of the request or attach it to specific content blocks. A top-level example in Python looks like this:

```python
client = anthropic.Anthropic()

response = client.messages.create(
    model="claude-opus-5-6",
    max_tokens=1024,
    cache_control={"type": "ephemeral"},
    messages=[
        {
            "role": "user",
            "content": "Analyze the major themes in 'Pride and Prejudice'.",
        }
    ],
)
print(response.usage.model_dump_json())
```

To see whether caching is taking effect, inspect `cache_creation_input_tokens` and `cache_read_input_tokens` in the usage data that the API returns.